An owner's final opportunity to reconsider a payroll run comes just before the run sheet turns into paychecks. That is why a phrase such as "with 2 flags still open" belongs in the closing request for approval, even though two open flags mean the owner has already decided to leave them unresolved. The instruction to repeat the count comes from the approval question rules of the payroll-prep skill, part of Anthropic's Small Business plugin.